**Q: Manual paging in the Anthropic TypeScript SDK: how do I know there's more, and how do I move forward?**

The page object handles both. When you await a list method such as `client.messages.batches.list()`, the result has two convenience methods: `hasNextPage()` tells you whether another page exists, and `getNextPage()` fetches it. Declare the variable with `let`, because you reassign it on each pass:

```typescript
let page = await client.messages.batches.list({ limit: 20 });
console.log(page.data);

while (page.hasNextPage()) {
  page = await page.getNextPage();
  console.log(page.data);
}
```

Process the first page's `data` before entering the loop, since the loop body starts by replacing `page` with the next one. If page boundaries don't matter to you, `for await ... of` on the list call iterates across all pages automatically.